# Decision guide: running a team review of a Claude Design project

Designs made with Claude Design, which is available on Free, Pro, Max, Ultra, Team, and Enterprise plans, start private to their creator. Clicking "Share" lets you choose who can open a design and whether they can view, comment on, or edit it. Four known limitations affect how to organize the review.

| Decision | What to know | What to do |
|---|---|---|
| Which device should I share from? | The Claude app for iOS and Android can't change sharing settings. | Set access in Claude on web or desktop. |
| Should several people edit together? | Simultaneous editing by two or more people is still basic and may not work reliably. | Consider having one person edit at a time while others comment. |
| Where do I read the feedback? | Inline comments, the notes left on a design, occasionally fail to show on the page. | Open the comments view, where they remain visible. |
| Can I roll back after the review? | Version history isn't available in Claude Design yet. | Ask Claude to save the project before a major change. |

For the last case, a request such as "Save what we have and try a completely different approach" makes Claude save the current project and confirm its location.

A designer who is leaving for the day with only a phone should therefore adjust access on web or desktop beforehand. The mobile app still lets that designer view the design full screen in the Artifacts tab and edit it. Before concluding that a reviewer left no notes, the designer should look in the comments view.